Electronics hobbyists using a circuit-debugging helper could open a panel to see how Claude reasoned about a fault. When the developer adopted Claude Sonnet 4 after its launch, the panel read like a condensed account of the reasoning, and he suspected his parser was dropping text.

The parser was fine. Claude Opus 4 and Claude Sonnet 4 launched on May 22, 2025 with extended thinking, the capability of thinking step by step. For these Claude 4 models, the default behavior returned a summary of Claude's full thinking process. The full thinking was also returned, but encrypted, in the `signature` field of the `thinking` block output.

So each `thinking` block offered a readable summary suitable for the panel, while `signature` held encrypted content that was not readable text. The developer relabeled the panel "reasoning summary" to describe what Claude Sonnet 4 returned by default.